# One chat, five nights: what a Compliance API export sees

A Claude Enterprise organization runs a nightly export on List chats (`GET /v1/compliance/apps/chats`) in the recommended form: no `user_ids[]`, `order_by=updated_at`, and an initial bound of `updated_at.gte=2025-06-01T00:00:00Z`. Without enumerating users, that loop reaches every chat the key covers, including new ones, ones with fresh messages and ones deleted in claude.ai. Each run resumes from the cursor saved by the previous one. The timeline follows a single chat.

**Monday.** A user starts the chat. It appears as new, and the job stores it under its `id`.

**Tuesday.** The user sends another message and moves the chat into a project. Either change alone would resurface it. The job overwrites the record for that `id`, since processing is idempotent.

**Wednesday.** The user renames the chat. It may be absent from tonight's results, because renames and similar edits are not guaranteed to make a chat reappear.

**Thursday.** The user deletes the chat in claude.ai. Its message content, attached files, tool-generated files and artifacts go with it, except for certain defined content that remains after a delete. The chat is listed again with `deleted_at` filled in and an empty `name`, and its messages would come back without content. The job logs a deletion rather than an update, as there is no content left to fetch.

**Friday.** The chat is hard-deleted through the Compliance API itself. From now on it is not retrievable. Expiry of the organization's retention window leads to the same state.

Had neither deletion happened, the chat's content, like file and project content, would have been retained for as long as the organization's retention policy allows.